Bringing Anthropic's models to enterprise data where it already lives, inside the security and governance boundaries of the AI Data Cloud, is how one Snowflake executive summed up the Snowflake and Anthropic partnership. The same executive said the partnership "represents a massive leap forward." The words, quoted in Anthropic's Snowflake case study, are those of Christian Kleinerman, Snowflake's EVP of Product.